Opens, clicks, bounces and unsubscribes are the four measures available in Claude for any sent campaign, and they come with the sent content and a screenshot showing that content. A user might ask for them by writing "Summarise my last four campaigns and tell me what's working." The reporting comes from the Campaign Monitor plugin in the Claude marketplace, which links Claude to the Campaign Monitor marketing platform.